**I just moved a new model to the top of our model list in Claude Desktop. Will people who already chose a different model get switched over, or are they stuck on their old pick?**

On Claude Desktop on third-party (3P) 20.12914.0 or later, most of them are switched. The first entry in `inferenceModels` is the default model, and when you put another model there, it replaces users' earlier choices one time, at the latest when each user next starts Claude Desktop. After that, users are free to pick another model again.

Timing matters: if the change reaches a device before its user has started version 20.12914.0, nothing is replaced. Some choices also survive the change, including models in another region or on another gateway route, and models with names of your own.